Priya owns a wholesale bakery and likes her new list of potential buyers, but she would rather work from the spreadsheet than load everything into her customer database. She wonders whether saying no leaves the job half done.

It does not. Her list came from the lead-finder skill in Anthropic's Small Business plugin, which writes prospects to a CRM, the system for tracking customers and contacts, only after an explicit yes. The skill's output template covers the other answer too: "If they decline, the XLSX is the deliverable. That is a complete outcome, not a partial one."

When Priya declines, no records are created in her CRM. The XLSX file, which holds the full ranked list with all its columns, is the finished result, and she can start contacting buyers from it.